# How to find the right identifiers when creating an agent in C#, Go or Java on Amazon Bedrock

Creating an agent with the Claude Managed Agents beta on Amazon Bedrock involves four names that vary by SDK language. Look them up in this order.

**1. The resource.** Use these paths even if another Claude Managed Agents guide prints something else.

| Language | Agents | Sessions |
| --- | --- | --- |
| C# | `client.Beta.Agents` | `client.Beta.Sessions` |
| Go | `client.Beta.Bedrock.Agents` | `client.Beta.Bedrock.Sessions` |
| Java | `client.beta().bedrock().agents()` | `client.beta().bedrock().sessions()` |

For comparison, Python uses `client.beta.agents` and `client.beta.sessions`, and PHP uses `$client->beta->agents` and `$client->beta->sessions`.

**2. The parameter type.** It lists the fields that an agent creation request accepts.

- C#: `Anthropic.Models.Beta.Bedrock.Agents.BedrockAgentCreateParams`
- Go: `anthropic.BetaBedrockAgentNewParams`
- Java: `com.anthropic.models.beta.bedrock.agents.BedrockAgentCreateParams`

**3. The model field.** It is `Model` in C# and Go and `model` in Java. Its value is the inference profile ID of a Claude model. In a US region, `us.anthropic.claude-sonnet-5-5` is an example. The leading part of the ID, such as `us.`, `eu.` or `global.`, decides where the model runs.

**4. The role field.** Amazon Bedrock requires an execution identity on a new agent. Write `ExecutionIdentity` in C# and Go and `executionIdentity` in Java (PHP shares the Java spelling, and Python uses `execution_identity`). The field names the IAM role under which the agent's sessions run. A session can name a different role, and then that role applies instead. AWS's page "Run your first agent on Amazon Bedrock AgentCore Runtime" gives the field's format along with sample requests.